Employees at a small design studio keep sending the expense bot notes like "taxi to the client" with no price. Priya, the freelancer who maintains the bot, wants it to ask for the amount instead of starting an agent run.

With the Claude Agent SDK in Python, a plain function does this. It returns a pair, `(allowed, message)`: whether the input may proceed and, if it may not, the text to show.

```python
import re

def has_dollar_amount_check(user_input: str) -> tuple[bool, str | None]:
    if re.search(r"\$\d+", user_input):
        return True, None
    return False, "I need a dollar amount to process this. Please include one (e.g., '$47')."
```

"Lunch with Acme, $47" matches the pattern and yields `(True, None)`. The taxi note yields `False` plus the rejection sentence. Priya calls the function before opening `ClaudeSDKClient`, prints the message and returns early when the first value is `False`.